**`code_execution` is on. What's left for my app to do?**

Usually just read the final answer. `code_execution` is a Claude API server tool, like `web_search`, `web_fetch` and `tool_search`, which means Anthropic runs the code. Your application enables the tool in the request and normally takes no part in the execution loop.

Two main exceptions bring you back in. The first is a paused loop: the response arrives with `stop_reason: "pause_turn"`, the work isn't complete, and you re-send the conversation, including the paused response, so that Claude can continue. The second is a turn in which Claude also calls a client tool, one that your application runs. Your code has to return that client tool's result.